**Input fields of a Claude Code `Stop` hook**

A `Stop` hook, which Claude Code runs when the main agent has finished responding, receives the common input fields plus four of its own: `stop_hook_active`, `last_assistant_message`, `background_tasks`, and `session_crons`. The `hook_event_name` field is set to `"Stop"`. This shortened input omits the other common fields:

```json
{
  "hook_event_name": "Stop",
  "stop_hook_active": true,
  "last_assistant_message": "I've completed the refactoring. Here's a summary...",
  "background_tasks": [],
  "session_crons": []
}
```